Noor has a laptop and a large external monitor. During a long database migration, she wants the code changes full size on the big display while the conversation stays on the laptop. Stretching a single window across both screens has been awkward.

In the Code tab of the Claude Desktop app, a pane such as the diff or the terminal can be popped out into a window of its own. Noor pops out the diff pane and moves that window to the monitor. Claude carries on working in the main window the whole time. When her review is finished, she docks the pane back.

The pane layout and terminal need Claude Desktop v1.2581.0 or later.